When an application on Claude Platform has to turn text in one known language into another known language, giving only the destination leaves the input language unstated. Spelling out both input and output languages improves reliability. For German messages that need to come back as Korean with no added commentary, the instruction to Claude can read `Translate the user's message from German to Korean. Respond with only the translation.` The technique is simply to name both languages in the prompt.